# Choosing among four Claude Agent SDK permission modes

A permission mode in the Claude Agent SDK gives global control over how Claude uses tools. You set it with `permission_mode` in Python or `permissionMode` in TypeScript. The modes differ in which calls reach `canUseTool`, the callback in your application that handles calls still needing approval. This guide matches four of the modes to common situations.

**You are prototyping or working in an isolated directory, and you trust Claude's edits.** Pick `acceptEdits`. File operations are auto-approved, so Claude edits code without prompting and iteration is faster. Other tools, such as Bash commands that aren't filesystem operations, still need normal permissions.

**You run a headless agent and want a hard deny wherever a prompt would appear.** Pick `dontAsk`. Claude Code denies those calls and doesn't invoke `canUseTool` for them, although a mod you installed can still approve some of them.

**You want to see an approach first, as in a code review or before a large change.** Pick `plan`. Claude explores the codebase and produces a plan. While it plans, `AskUserQuestion` calls and most file-tool edits outside protected paths come to your callback even if an allow rule matches. Those edits also come to the callback when a `PreToolUse` hook returns `allow`.

**You have a controlled environment and trust every operation Claude could perform.** Only in that case consider `bypassPermissions`. Tool uses are approved without prompting, apart from the actions that no mode auto-approves, and Claude has full system access. Tools missing from `allowed_tools` are approved as well. On Linux and macOS, run this mode as a non-root user to avoid a startup failure.